# How to Delete a Workspace Member from the Command Line (Claude API, curl)

These steps take a user out of a workspace through the Claude API's Delete Workspace Member endpoint, using only curl and three shell variables.

1. Put the ID of the Workspace in `WORKSPACE_ID`. An example value is `wrkspc_01AbCdEfGhJkLmNpQrStUvWx`.
2. Put the ID of the User in `USER_ID`. An example value is `user_01WxYzAbCdEfGhJkMnPqRsTu`. These two strings fill the endpoint's path parameters, `workspace_id` and `user_id`.
3. Make sure `ANTHROPIC_API_KEY` holds your API key.
4. Run the request:

```bash
curl https://api.anthropic.com/v1/organizations/workspaces/$WORKSPACE_ID/members/$USER_ID \
    -X DELETE \
    -H 'anthropic-version: 2026-10-21' \
    -H "Authorization: Bearer $ANTHROPIC_API_KEY"
```

Each flag has one job. `-X DELETE` selects the HTTP method. The first `-H` sends the `anthropic-version` header with the value `2026-10-21`; on this endpoint that header is an optional string. The second `-H` supplies the key as a Bearer token in the `Authorization` header.

Note the quoting. The `Authorization` header sits in double quotes so that the shell expands `$ANTHROPIC_API_KEY`, whereas the version header contains no variable and uses single quotes.

If the call is refused with HTTP status 403, inspect `error.details.error_code` in the response body, where the value `sandbox_egress_restricted` can appear. The general HTTP errors that any Claude API method may return are possible here as well.